**We have months of logged Claude agent runs. Any use for them before we ship a new limit?**

Yes, replay the proposed limit against them first. For any token, call or time limit, count two things: how many recorded tasks it would have ended, and how many of those tasks were answered correctly. The second count is the one that shows damage, since a hard stop such as `max_tokens`, a cap on calls per task or a task timeout costs an answer each time it fires. If many correct runs fall past the line, the limit is cutting into healthy work. Place it above what healthy tasks need, then confirm on your eval that quality holds once the limit is live.